**Q: I'm about to set up the commercial-legal plugin for the first time. If a setup question needs a long answer from me, will Claude just keep going while I'm still writing?**

It is instructed not to. The plugin's cold-start-interview skill, in the GitHub repository anthropics/claude-for-legal, sorts setup questions into two kinds. Quick ones take a tap: pick A/B/C, give a dollar number, answer yes or no. Others need you to type, describe something or share a document, such as your playbook, escalation matrix or seed agreements (signed contracts it learns your positions from). For that second kind, the skill tells Claude to say "This one needs a typed answer — I'll wait" and to hold the next question until you respond.